Sending a chat message in a Zoom Video SDK app for Windows uses `sendChatToAll(message)` for everyone or `sendChatToUser(user, message)` for one person, both on `IZoomVideoSDKChatHelper`. Commands follow a similar split, with `sendCommandToAll(cmd)` and `sendCommand(user, cmd)` on `IZoomVideoSDKCmdChannel`. Removing a user, handing over the host role, naming a manager or renaming someone calls `removeUser(user)`, `makeHost(user)`, `makeManager(user)` or `changeName(user, name)`, which the Zoom plugin's guide in knowledge-work-plugins places on `IZoomVideoSDKUserHelper`.